**Could someone show me actual code for preparing a high-DPI canvas before calling `drawImage` in a Zoom Layers app? I'm new to canvas scaling.**

The Zoom plugin's Layers API reference, in Anthropic's knowledge-work-plugins repository, uses this pattern because `drawImage()` does not directly support HiDPI image sizes:

```javascript
const dpr = window.devicePixelRatio || 1;
const canvas = document.createElement('canvas');
canvas.width = 1280 * dpr;
canvas.height = 720 * dpr;
const ctx = canvas.getContext('2d');
ctx.scale(dpr, dpr);
// ... draw at logical pixels ...
const imageData = ctx.getImageData(0, 0, canvas.width, canvas.height);

await zoomSdk.drawImage({
  imageData,
  x: 0, y: 0,
  zIndex: 0
});
```

`dpr` holds the device pixel ratio, falling back to `1`. The canvas dimensions are multiplied by it, and `ctx.scale(dpr, dpr)` lets you draw at logical pixels. The `getImageData()` call then covers the full canvas.